Network retries at a laundromat chain revealed something odd: the same signed request reached the token endpoint twice, and both copies earned an access token for the machine-status tools.

The signed request is a workload authorization grant, the JWT that a self-hosted Claude Managed Agents deployment exchanges at an OAuth authorization server. A valid signature is only one of the required checks. Three claims need their own test on every request:

- `jti` must be new, so a grant with a `jti` that was seen before is rejected.
- `exp` must not have passed.
- `aud` must hold the authorization server's own issuer URL.

The chain's server skipped the `jti` test, which is why the second copy succeeded. If the server can't be made to perform it, it must not accept grants, and the deployment's operator should first ask their Anthropic account team.